When nothing downloads immediately after a user clicks "Export data" in Claude's Settings > Privacy, that is expected behavior. Generating the export can take a little time, and the result arrives as an emailed download link after processing finishes. The place to look is the inbox of the email address tied to the Claude account. Before using the link, the user needs to be signed in to the account whose data was exported.